**Web settings of a `self` entry**

In the `predefined_agents` list of `subagents`, a Claude Managed Agents (beta) multiagent session can include this entry:

```json
{"type": "self"}
```

It has no web settings of its own. For `web_search` and `web_fetch`, it follows the current settings of the session's agent, such as `allowed_domains` or `blocked_domains`. Other listed agents can bring their own lists, which are fixed at session creation, but this entry has none to bring.